A wholesale bakery's flour market tracker works on the Claude API as a Managed Agents agent that reads only milling trade sites. It is now moving to Google Cloud, and the developer sees two Claude offerings there with nearly the same name.

They differ for web domain restrictions, the `allowed_domains` and `blocked_domains` lists on `web_search` and `web_fetch`. Claude Models on Google Cloud (Anthropic managed) has the same support as the Claude API and Claude Platform on AWS: Messages API Available, Managed Agents in Beta with the `managed-agents-2026-04-01` header. Claude Models on Google Cloud (Google managed) matches Microsoft Foundry instead, with only the Messages API listed, as Available. All models are supported in each case.

To keep its lists on the agent toolset, the tracker belongs on the Anthropic managed offering. On the Google managed one, the lists would go on the tool in each Messages API request.